**I've got database schemas, API docs and a pile of company policies I'd like Claude to consult while it works. Where do those belong in a skill?**

They belong in the skill's `references/` directory. The skill-development skill in Anthropic's plugin-dev toolkit describes that folder as documentation meant to be loaded into context as needed to inform Claude's process and thinking. Its listed use cases are database schemas, API documentation, domain knowledge, company policies and detailed workflow guides, with example files such as `references/api_docs.md` for API specifications and `references/policies.md` for company policies. The benefit is that `SKILL.md`, the skill's required main file, stays lean, because reference files are loaded only when Claude determines they are needed.